# Troubleshooting: task commands ignore the PAC script in Claude Desktop on 3P

**Symptom.** Sign-in and inference work through the corporate proxy, but commands such as `curl`, `pip` or `npm` in a task connect directly. These commands execute in the sandboxed shell, an isolated environment with its own proxy handling.

**Check the platform first.** With no proxy-related configuration, the shell on macOS and Windows follows the OS proxy settings and evaluates a PAC (proxy auto-configuration) script per request by itself. On Linux, direct connections are expected, because no proxy settings reach the shell.

**Background for macOS and Windows.** The shell relies on a private copy of the script. The app downloads it from the address in the OS proxy settings when the sandbox starts. If there is no copy, commands go direct, or through a proxy server that the OS settings also name.

**Cause 1: a plain `http://` address on macOS.** The OS refuses the download from an address such as `http://pac.example.com/proxy.pac`, while the app and the agent (the Claude Code engine) stay proxied as the script directs. Exceptions exist for dotless host names, `.local` names, loopback addresses and private-network IPv4 addresses like `10.0.0.5`. Fix: serve the script over `https://`.

**Cause 2: the download failed at sandbox start.** This can happen right after a VPN change, and any response that is not a PAC script, such as a sign-in page, also counts as a failure. For the OS-configured address, the app retries for about a minute and tries again whenever new commands start in the sandbox. Once a retry succeeds, commands started afterward use the script with no app restart. A script the shell already holds from the same address survives a failed download.